**Why would I bother with Claude for Sheets when I already chain prompts one after another?**

I've been running my prompt tests in sequence, and it works, though slowly.

**Answer:** A reference answer in the evaluation set of the Claude Cookbook's "Retrieval augmented generation" guide (July 2, 2024) gives two reasons. The first addresses your slowdown: Claude for Sheets lets you test prompts across evaluation suites in parallel, which is faster than running chained prompts sequentially. The second is the type of work, because Claude for Sheets is well suited to office tasks such as survey analysis and data processing.

In the guide's recorded run, the judge, Claude 3.5 Sonnet, treated parallel testing and office tasks as the two key benefits and accepted a generated answer that covered both.